firecrawl-mcp-server adds web scraping capabilities to Claude. It is one of the popular servers built on the Model Context Protocol (MCP), which lets Claude Code connect to external services and tools. A developer who connects firecrawl-mcp-server to the MCP client inside Claude Code extends Claude with the ability to scrape the web.